# Loading tools up front or on demand: a textbook introduction to Claude's tool search tool

An application that calls Claude through the Messages API describes its tools in the `tools` array. With standard tool calling, every definition enters the context window at the start. The tool search tool changes this: definitions marked `defer_loading: true` stay out of context until Claude searches the catalog and loads the ones that match.

On-demand loading pays off when the catalog is large or unstable. A single one of the following signs justifies it: the application offers 10 or more tools, the definitions take up more than 10k tokens, selection accuracy falls as tools are added, several MCP servers are aggregated (200+ tools), or the library keeps growing over time.

Standard tool calling is the better fit in three situations: there are fewer than 10 tools, every request uses every tool, or the definitions total less than 100 tokens.

Adopting tool search does not mean deferring everything. The 3–5 tools that are used most often should remain non-deferred. The search tool itself must not be deferred along with all the others, since a request in which every tool is deferred fails with a 400 error. A non-deferred tool is also the place for the prompt caching breakpoint: the API answers with a 400 when one tool has both `cache_control` and `defer_loading: true`.

Because deferred definitions are not in context at the start, a recommended step is to add a system prompt section that names the categories of tools on offer. One sentence can serve:

```text
You can search for tools to interact with Slack, GitHub, and Jira.
```